Creating a new investment thesis and updating an existing one with new data points are both handled through one skill in the equity-research plugin of Anthropic's anthropics/financial-services repository. That skill is `thesis-tracker`, and Claude is told to load it when the user runs the `/thesis` slash command. According to the repository's README, nothing in the repository constitutes investment advice, and its agents draft analyst work product for human sign-off and do not make investment recommendations.